A stargazing app's Python developer has finished comparing results and wants the few lines that move her observation-planning agent to `claude-opus-5-6`. The agent lives in Claude Managed Agents (beta), and she has already retrieved it into the variable `agent`. The Python SDK call passes the agent's ID, its version, and a `model` object:

```python
updated_agent = client.beta.agents.update(
    agent.id,
    version=agent.version,
    model={
        "id": "claude-opus-5-6",
        "effort": "medium",
        "inference_geo": "us",
    },
)

print(updated_agent.model)
```

Printing `updated_agent.model` shows the result. The `effort` entry sets the model's effort level and `inference_geo` pins where inference runs. Both are choices, to be changed or removed to match her agent. If she wants to keep fast mode, which carries premium prices, she adds `"speed": "fast"`, provided the new model supports it. A setting that the new model doesn't support causes a 400 error and leaves the agent as it was.